Sofia has checked the spelling of her repository's name four times. It's open in another browser tab, it clearly exists, and the listing form still claims it can't be found. The repository is private.

In the developer portal for Anthropic's directory at claude.ai/directory/manage, this message doesn't have to mean a typo. Before the submitter has agreed to the source upload (the confirmation that the source goes to Anthropic for scanning and review), **Validate** shows only **Couldn’t find that repository, branch, tag, or commit** for a private repository while the GitHub account isn't connected, can't see the repository, or can't push to it. The portal doesn't confirm that a private repository exists to someone who can't see it.

Sofia should check that her GitHub account is connected in the Claude organization she is submitting from and can push to the repository, then validate again.